On Sunday evening a garden-supply wholesaler generates reorder notes for each store, and buyers read them on Monday. The job runs as a live Claude API agent that calls tools for stock levels and recent sales, one store after another.

No one is waiting on these responses, so the Batch API fits. Batch processing lowers cost and adds latency, which this schedule can absorb. The tool loop can be flattened if necessary: the application pre-fetches each store's stock and sales figures, places them in the prompt, and sends one request per store.

Two cases rule this out. A buyer asking a question on screen is a waiting user and should stay off the Batch API. Flattening can also change how the model reasons, for instance when one lookup determines the next. The developer compares eval results before and after, and skips the change if the reasoning shifts.